# Code Review: Indexing Loop for Contextual Retrieval (Python)

Contextual retrieval, from Claude Academy's "Claude with Amazon Bedrock" course, has Claude write a short snippet that situates each chunk of a document before the chunk is indexed for retrieval-augmented generation (RAG). The document in this change is too large for one prompt. `add_user_message`, `chat` and `retriever` are the example's own helpers, and `prompt` is the situating prompt filled with `source_text` and `text_chunk`.

**Submitted end of `add_context(text_chunk, source_text)`:**

```python
    messages = []
    add_user_message(messages, prompt)
    result = chat(messages)
    return result["text"]
```

**Comment 1.** This return drops the original chunk. A contextualized chunk is the generated context combined with the chunk text, and that combined text is what belongs in the vector and BM25 indexes. Place the context first:

```python
    return result["text"] + "\n" + text_chunk
```

**Submitted loop:**

```python
for i, chunk in enumerate(chunks):
    context = "\n".join(chunks[max(0, i - num_prev_chunks):i])
    retriever.add_document({"content": add_context(chunk, context)})
```

**Comment 2.** The slice of preceding chunks is correct and supplies local context. The opening chunks are missing, though, and those often hold summaries or abstracts. Reduced context for a large document should include both groups:

```python
for i, chunk in enumerate(chunks):
    context_parts = []
    context_parts.extend(chunks[:min(num_start_chunks, len(chunks))])

    start_idx = max(0, i - num_prev_chunks)
    context_parts.extend(chunks[start_idx:i])

    context = "\n".join(context_parts)

    contextualized_chunk = add_context(chunk, context)
    retriever.add_document({"content": contextualized_chunk})
```

**Check.** With nine chunks, `num_start_chunks = 3` and `num_prev_chunks = 2`, the ninth chunk has `i = 8`. The first slice, `chunks[:3]`, yields chunks 1 to 3, and the second, `chunks[6:8]`, yields chunks 7 and 8.